A used-bike marketplace has an agent-written program that sends each listing to a worker for a price estimate. The developer wants to tick off each finished worker and copy the value it handed back into a spreadsheet, and has been hunting through events for that value.

Claude Managed Agents (beta) supports the first wish only. The program is a workflow, and each worker is a session thread of the workflow run. When a run thread is done, `session.thread_status_terminated` for it arrives on the primary thread's stream, `/v1/sessions/{session_id}/events/stream`. That event is what ticks the box.

The hunt can stop, because no event records the result that a thread returned to the workflow. The spreadsheet feature should not be designed around finding one, and the terminated event should be read as a completion signal alone.